The date of creation decides how an artifact made in Claude Cowork behaves. Something built in Cowork on September 1, 2026, for example, falls after the cutoff of August 19, 2026, so it acts as a regular Claude artifact. Work from before the cutoff is called a live artifact instead. Organizations with customer-managed encryption keys (CMEK), zero data retention (ZDR), or a HIPAA-ready configuration are the exception and stay on live artifacts.